# Incident Review: Declined Claude API Requests During a Product Launch

**Summary.** A ticketing application calls Claude Sonnet 4.6 (`claude-sonnet-4-6`) through the Messages API with `service_tier="auto"`. The organization has a Priority Tier commitment for that model. During a launch-day traffic spike, some requests were declined, and the on-call engineer had assumed that the commitment ruled this out.

**What Priority Tier provides.** The Claude API puts Priority Tier requests ahead of all other requests, and that ordering helps minimize "server overloaded" errors even at peak times. It is open only to organizations with an existing capacity commitment, until their contract end date.

**Finding 1: running out of Priority Tier capacity was not the cause.** Tier assignment happens request by request and depends on the organization having sufficient Priority Tier input tokens per minute and output tokens per minute. A request that lacks this capacity proceeds at standard tier.

**Finding 2: the regular rate limits were the cause.** Priority Tier traffic draws on the committed capacity and on the regular rate limits together. Once servicing a request would exceed the rate limits, the API declines it.

**Finding 3: useful response headers were being discarded.** Responses to `"auto"` requests for a model with a commitment carry these six headers:

```text
anthropic-priority-input-tokens-limit
anthropic-priority-input-tokens-remaining
anthropic-priority-input-tokens-reset
anthropic-priority-output-tokens-limit
anthropic-priority-output-tokens-remaining
anthropic-priority-output-tokens-reset
```

Seeing them tells you the request was eligible for Priority Tier. They do not prove that it received Priority Tier, since they are present even when the request was over the limit.

**Actions.** The team will record the six headers on each response, and launch planning will check expected traffic against the regular rate limits as well as the Priority Tier commitment.